`InstantCompactingChatSession` is the Python class in the Claude Cookbook's "Session memory compaction" recipe that maintains the session memory, a summary of the conversation, through background updates. It runs those updates with `threading.Thread`, so the chat is not blocked while Claude writes or refreshes the summary. The threads are daemon threads, which means background work does not prevent the program from exiting. The constructor reserves an attribute for the update thread:

```python
import threading

self._update_thread: threading.Thread | None = None
```